**Quality Register dashboard**

The Quality Register dashboard is the consumer of the quality register record in Anthropic's claude-for-manufacturing plugin. Whenever a run writes a register row, the dashboard is rebuilt from every row, not only from the one just written. The record it reads serves two of the plugin's chains, which are sequences of steps joined by handoff contracts: chain 2, running from inspection to CAPA (corrective and preventive action), and chain 5, running from a supplier escape to an alternate source.